**Q: Does Oak keep my data or my pupils' details if I connect it to Claude?**

Oak National Academy says it does not. Under the heading "Safe and in your control," its Claude connector listing states: "Oak does not store your personal data or your pupils' information through this connection." The statement names two categories, the user's own personal data and information about pupils. It is Oak's statement about Oak's own storage, and its scope is this particular connection, the one that brings Oak's free teaching resources for England's national curriculum into conversations with Claude.